OAuth tokens in Claude Desktop on third-party (3P), from in-app Google sign-in and from MCP servers with `oauth: true` in `managedMcpServers` or in an `org-plugins/` plugin, are stored in the application-data directory. They are encrypted with Keychain on macOS, DPAPI on Windows, or GNOME Keyring or KWallet on Linux. On Linux without an unlocked keyring, version 20.10192.0 or later keeps them only in memory until the user quits. Version 20.12914.0 or later does likewise on a Mac whose keychain can't be opened and on Windows while secure storage is unavailable.